**`terraform/` in the Claude apps gateway AWS bundle**

The `terraform/` directory of `examples/gateway/aws`, in the `anthropics/claude-code` GitHub repository, provisions Claude apps gateway declaratively. Its scope is the same ECS Fargate scope that the bundle's `setup.sh` script covers. It is applied in three steps:

1. Run a targeted apply for the Amazon ECR repository.
2. Build and push the gateway image.
3. Run the full apply.

As with the rest of the bundle, it is a working example to review and adapt rather than a supported production deployment.